A Managed Agents session reuses cached prompt prefixes without any opt-in step. Its entries default to a 5-minute lifetime, and the usage of the session shows what was read from and written to the cache. A Messages API request gets this reuse only after the developer adds `cache_control`, either as a top-level field or on individual blocks. Both behaviors are forms of prompt caching on Claude Platform.